# MCP Integration in Claude Code Plugins: An Introduction

The Model Context Protocol (MCP) is the means by which a Claude Code plugin exposes an external service as structured tools inside Claude Code. Guidance on doing this is in the mcp-integration skill, version 0.1.0, one of seven skills in the plugin-dev toolkit in the anthropics/claude-plugins-official GitHub repository. Its description says to use the skill when a user asks to "add MCP server", "integrate MCP", "configure MCP in plugin", "use .mcp.json", "set up Model Context Protocol" or "connect external service". It also applies when the user mentions "${CLAUDE_PLUGIN_ROOT} with MCP" or discusses the server types SSE, stdio, HTTP and WebSocket.

The skill names four key capabilities. A plugin can connect to external services such as databases, APIs and file systems. A single service can supply 10+ related tools. OAuth and complex authentication flows can be handled. MCP servers can also be bundled with the plugin so that setup is automatic.

Bundling happens in one of two places. The skill recommends a dedicated `.mcp.json` file at the plugin root, because it separates concerns clearly, is easier to maintain and works better with multiple servers. The alternative is an inline `mcpServers` field in `plugin.json`, which keeps everything in one configuration file and is good for simple single-server plugins.

Four server types are covered. A stdio server is a local process; the skill's stdio examples are written with `command`, `args` and `env` and carry no `type` field. The other three are declared with `type` and a `url`: `"type": "sse"` for Server-Sent Events, `"type": "http"` for a REST API, and `"type": "ws"` for real-time WebSocket communication.